**Q: Could someone show me a complete curl command for creating a memory on Amazon Bedrock? I can't work out how the request gets authenticated.**

Anthropic's example for the Claude API's beta Create a Memory endpoint on Amazon Bedrock signs the call with AWS Signature Version 4 (SigV4), using your AWS credentials:

```bash
curl https://bedrock.$AWS_REGION.amazonaws.com/anthropic/v1/memory_stores/$MEMORY_STORE_ID/memories \
    -H 'Content-Type: application/json' \
    -H 'anthropic-version: 2026-10-21' \
    -H 'anthropic-beta: managed-agents-2026-04-01' \
    --aws-sigv4 "aws:amz:$AWS_REGION:bedrock" \
    --user "$AWS_ACCESS_KEY_ID:$AWS_SECRET_ACCESS_KEY" \
    -H "x-amz-security-token: $AWS_SESSION_TOKEN" \
    -d '{
          "content": "content",
          "path": "/P"
        }'
```

Three lines handle authentication. `--aws-sigv4` signs for the `bedrock` service in your region, `--user` supplies the access key ID and secret access key, and the `x-amz-security-token` header carries the session token. Set `MEMORY_STORE_ID` to the `memstore_...` ID of your memory store. The body creates a memory at the path `/P` whose text is the word `content`.